**Why is my session stream missing the first events?**

*I send the user message to my Managed Agents session, then open the event stream, figuring it replays everything from the start. Early output is missing. Bug?*

That's expected: the stream does not replay. A Claude Managed Agents (beta) session event stream, delivered over server-sent events (SSE), carries only events that occur after it opens. Reverse your order and follow the stream-first pattern, opening the stream before sending the message. In the Go SDK:

```go
stream := client.Beta.Sessions.Events.StreamEvents(ctx, session.ID, anthropic.BetaSessionEventStreamParams{})
defer stream.Close()

if _, err := client.Beta.Sessions.Events.Send(ctx, session.ID, anthropic.BetaSessionEventSendParams{
    Events: []anthropic.BetaManagedAgentsEventParamsUnion{{
        OfUserMessage: &anthropic.BetaManagedAgentsUserMessageEventParams{
            Content: []anthropic.BetaManagedAgentsUserMessageEventParamsContentUnion{{
                OfText: &anthropic.BetaManagedAgentsTextBlockParam{
                    Text: "Summarize the repo README",
                },
            }},
        },
    }},
}); err != nil {
    panic(err)
}
```

After the send, read events with `stream.Next()` and `stream.Current()`.